A logistics company is winding down an internal dispatch assistant and wants Claude's safety data to stop landing in its own Amazon S3 bucket. An engineer proposes deleting the IAM roles first and cleaning up afterward.

That order is backwards for customer-owned storage with Enterprise Frontier Safeguards (EFS), a beta feature of Claude Platform. Through the Admin API, the shutdown has four steps, performed in sequence:

1. Detach the bucket from every workspace that uses it.
2. Keep the bucket while it drains.
3. Delete its External Storage, which is Anthropic's record of the bucket.
4. Remove Anthropic's access by removing the bucket's IAM roles.

Access comes last for two reasons. A detach doesn't take effect right away, so new data can still head to the bucket for a while, and Anthropic's access has to remain until the External Storage delete finishes.